**Can I count on the advisor's message always being text blocks? My code just joins `block.text` over the content.**

You can't. In Claude Managed Agents (beta header `managed-agents-2026-04-01`), the advisor, a more capable model consulted mid-turn, delivers its advice in the `content` of an `agent.thread_message_received` event whose `from_agent_name` is `anthropic.advisor`. That delivery can come back redacted, with the content withheld by the advisor model's policy. Look for a block of type `"redacted"` first, and join only the `"text"` blocks otherwise. In Python:

```python
def advice_text(content):
    if any(block.type == "redacted" for block in content):
        return "[redacted advice: content withheld by the advisor model's policy]"
    return "".join(block.text for block in content if block.type == "text")
```

Call it as `advice_text(ev.content)` on the event.